**Microsoft Outlook in Claude**

Microsoft Outlook is one of the applications covered by the Microsoft 365 connector for Claude, which Anthropic announced on October 16, 2025. Through the connector, Claude can access email threads, analyze communication patterns and extract insights from a user's correspondence. Anthropic gave three purposes for this access: understanding project status, understanding client feedback and understanding team alignment.